merchant-setup is a skill in the Xsolla AI Toolkit, a plugin listed in the Claude marketplace on claude.com. It is a guide for setting up a new Xsolla merchant account and obtaining API credentials. Its description says to use the skill whenever a user needs to create an Xsolla Publisher Account or get API keys, among other cases.